Sasha is scrolling through thousands of log lines on the server that relays her company's Claude Code traffic. She sent one test message from a colleague's laptop and is trying to locate it by guessing at timestamps, with several other people working at the same moment.

Two values in the logs of an LLM gateway, the server that forwards Claude Code requests to a model provider, let her narrow the search. The credential identifies the developer, and the `x-claude-code-session-id` header groups requests by session.

Sasha first filters by her colleague's credential, then uses the `x-claude-code-session-id` value to collect the requests from the test session. Finding the message in the gateway's logs is the final step in verifying a rollout. If a feature fails during the test, she checks the gateway against Claude Code's gateway requirements, such as forwarding headers and the body unchanged.